Two nearly identical values go into your identity provider so that people can sign in to a self-hosted Claude Managed Agents server's browser console. For a server at `cma.example.com`, the form without a final slash, `https://cma.example.com`, is the origin to allow for cross-origin (CORS) requests. The form ending in a slash, `https://cma.example.com/`, is added to the terminal-login application as its second redirect URI.